`storage_not_attachable` is an HTTP 400 code returned by the Claude API's beta Create Workspace endpoint (`POST /v1/organizations/workspaces`). It says that this External Storage can't be attached to a particular setting. The error's `field` names the setting, and the error's `message` says why the attachment isn't possible. Storage settings are part of `inference_data_privacy`, which requires `efs-2026-10-01` in the `anthropic-beta` header.